`mcpFileUploadsEnabled` and `mcpFileDownloadsEnabled` are keys of the managed configuration for Claude Desktop on 3P (19.28495.1 or later). They let Claude send files to managed MCP servers and save files from them. An administrator writes them outside any server's entry, not inside an item of `managedMcpServers`, which is the list of servers deployed to users' devices. Each key applies to all the `http` entries in that list.